A trial search in Anthropic's clinical-trial-protocol-skill returns up to 25 results unless `max_results` is changed, and 100 is the ceiling. Left at its default, `status` is "recruiting"; the alternatives are "active", "completed" and "all". Searches can also use `phase` ("1", "2", "3", "4", "early_phase1"), `condition` (such as "pancreatic cancer"), `intervention` (such as "pembrolizumab"), `sponsor` (such as "NIH") and `location` (such as "Boston"). These parameters belong to `search_clinical_trials`, a tool of the clinical trials MCP server that the anthropics/healthcare skill requires.